Kenji reviews a monorepo with several instruction files for Claude and has ten minutes to spot serious trouble. The claude-md-improver skill, from the CLAUDE.md Management plugin, lists seven red flags for CLAUDE.md files that he can scan for:

- commands that would fail because of wrong paths or missing dependencies
- references to deleted files or folders
- outdated tech versions
- text copied from templates without customization
- generic advice not specific to the project
- "TODO" items never completed
- duplicate information across multiple CLAUDE.md files

The last item applies directly to his case, since a monorepo with several such files may repeat the same content. The list sits in the skill's `quality-criteria.md` reference file.